**What archiving does and doesn't stop**

Archiving an agent in Claude Managed Agents (beta) makes it read-only, and the step cannot be undone. It affects sessions according to when they start. Sessions that already exist continue to run. New sessions cannot reference the archived agent. Because the agent is read-only, the API also rejects any update sent to it after it has been archived.